**Need config: run my Node check before every Bash call in Claude Code, and refuse the command if the check breaks.**

Use a `PreToolUse` hook, which fires before a tool call, and match it to the Bash tool. Put this in `.claude/settings.json`:

```json
{
  "hooks": {
    "PreToolUse": [
      {
        "matcher": "Bash",
        "hooks": [
          {
            "type": "command",
            "command": "node",
            "args": ["${CLAUDE_PROJECT_DIR}/.claude/hooks/check-command.js"],
            "onFailure": "block"
          }
        ]
      }
    ]
  }
}
```

Claude Code runs `check-command.js` from your project ahead of each Bash tool call. The `"onFailure": "block"` line is what stops the command when the script fails, for example because it's missing, crashes, or times out. That field requires Claude Code v2.1.295 or later.